**Putting DISC, 16 Types, Enneagram and Motivating Values results to use in Claude**

A team that has already taken DISC, 16 Types, Enneagram or Motivating Values, four personality and strengths assessments, can have those existing results converted into coaching within Claude. The coaching is meant to be used in the moment, while the user is working in a conversation. The Claude marketplace integration that does this is Cloverleaf, and these four are among the assessments it draws on.